"Confirm Integration Surface" is the first check in the Zoom plugin's Meeting SDK Linux runbook, from Anthropic's knowledge-work-plugins repository. It asks the developer to confirm that the integration is a Meeting SDK embed path for Linux, not just a REST `join_url`. It advises choosing the default/full UI first and moving to custom UI only after join/start is stable. It also notes that wrapper platforms, namely Web, React Native and Electron, require extra runtime and bridge checks.